To limit which Claude for Government tenants are reachable from its network, an agency needs a device that can inspect and modify HTTPS traffic, such as a forward proxy or secure web gateway. The device attaches the IDs of the permitted tenants, separated by commas, to each request it passes along to Claude for Government. Those IDs travel in a header called `Anthropic-Allowed-Tenant-Ids`, and injecting that header is how an agency puts tenant restrictions in place.